`history.extend(new_messages)` begins the bookkeeping that closes a successful, non-refused turn in hand-written Python code for message threads (beta, the Claude Messages API's temporary conversation storage). Claude's content is then appended as an assistant message, and the reply's id is saved for the next continue request. Because these lines run only at this point, a failed turn never enters `history`, the transcript that later replays resend in a new thread.

```python
history.extend(new_messages)
history.append({"role": "assistant", "content": reply.content})
previous_id = reply.id
```